**Test a Telemetry Destination (Claude API)**

`POST /v1/organizations/telemetry_destinations/{destination_id}/test` is the Claude API endpoint for testing a telemetry destination. The path parameter `destination_id` names the destination under test. When called, the endpoint sends one test span to that destination and reports how the destination answered, which shows whether delivery works. The outcome comes back in the response's `result` field, whose type is `success` or `failure`.

```
POST /v1/organizations/telemetry_destinations/{destination_id}/test
```